**One turn for the attachment, another for the instruction?**

*My mental model is that a user message holds a single thing, so I planned to send Claude the uploaded PDF in one message and my instruction in a second. Is that how the Rust SDK expects it?*

A single message can carry both. `MessageParam::user([...])` in the Anthropic Rust SDK accepts several content blocks, which are the individual pieces of a message, such as a file reference followed by a text prompt:

```rust
let question = MessageParam::user([
    DocumentBlockParam::from_file_id(&file.id).into(),
    ContentBlockParam::text("Summarize this report."),
]);
```

Here `file` is what the Files API returned from `client.files().upload(upload).await?`. The two entries are written differently: the document block is converted with `.into()`, whereas `ContentBlockParam::text(...)` is placed in the array as is.